New to a large codebase in a typed language, Kofi watches Claude Code search for a function name as text and then open several candidate files to find the real definition. He also runs the compiler by hand after each edit to see whether anything broke.

Code intelligence plugins for typed languages address both annoyances. They give Claude precise symbol navigation instead of text-based search, which reduces unnecessary file reads when exploring unfamiliar code. A single "go to definition" call replaces what might otherwise be a grep followed by reading multiple candidate files.

The installed language servers also report type errors automatically after edits, so Claude catches mistakes without running a compiler. Since token costs in Claude Code scale with context size, installing a plugin lowers Kofi's usage through the file reads it avoids.